Code that customized sampling needed attention before being pointed at Claude Opus 4.8 (`claude-opus-4-8`). As released on May 28, 2026, the model answered such requests with a 400 error, exactly as Claude Opus 4.7 did. The error was triggered by a non-default value, and it applied to three parameters: `top_k`, `top_p`, and `temperature`. A single one of them set away from its default was enough to produce it.